Halfway through a batch of test questions, Yuki's currency conversion function hit an unknown code and raised an exception. The script crashed, and the remaining questions never ran.

The agent loop in the Claude Cookbook "Tool evaluation" notebook (published September 10, 2025, Python, model `claude-sonnet-4-6`) catches such failures and hands them to the model as the tool's result:

```python
try:
    tool_response = eval(f"{tool_name}(**tool_use.input)")
except Exception as e:
    tool_response = f"Error executing tool {tool_name}: {str(e)}\n"
    tool_response += traceback.format_exc()
```

The result string starts with "Error executing tool", names the tool, gives the error message and adds the traceback. The loop sends it back like any other tool output and calls the API again. The notebook's system prompt also asks the agent to comment on tool errors in its feedback. Yuki should note that `eval` is for demonstration only; production code should use safer dispatch, such as a dictionary of functions.